The `/ip-legal:customize` skill in the ip-legal plugin of Anthropic's claude-for-legal repository handles shared-profile changes differently from IP-specific ones. Company name, industry, jurisdictions, practice setting and stage are shared values, and Claude is told to write them to this file:

```
~/.claude/plugins/config/claude-for-legal/company-profile.md
```

Claude is also told to note the reach of the edit: "This change affects all 12 plugins — any plugin that reads your jurisdiction footprint now sees [new value]."